**Absolute pixel coordinates from Claude vision**

Absolute pixel coordinates are the form in which Claude models, such as Claude Opus 5.6, report bounding boxes and points. Their frame of reference is the image Claude processes after any resizing, which can differ from the file originally uploaded. A developer aligns them with the original in one of two ways: pre-resize the image before sending it, or rescale the returned coordinates. Even when aligned, coordinate and localization outputs are approximate, so an application should verify them before depending on them.